MCPB manifest schema v0.4 is the schema version documented by the `build-mcpb` skill of Anthropic's mcp-server-dev plugin, in `build-mcpb/references/manifest-schema.md`. The skill packages a local stdio server with its runtime so that users can install it without Node or Python. The schema file itself is `schemas/mcpb-manifest-v0.4.schema.json` on the main branch of the `anthropics/mcpb` GitHub repository. The plugin last verified this version in 2026-03.